The Anthropic–Diode Computers reference design task, in which Claude produced a circuit board reference design from a chip's documentation, used a limited agentic setup. Claude was given tools to read and write files and to execute bash commands. It also had access to the compiler for Zener, which is Diode's language for PCB schematics, along with the language's documentation and a few examples, but nothing else.